Tomás, a computational biologist at a biotech startup, has two datasets in which every cell was measured in two ways. One is CITE-seq data, and the other pairs RNA with ATAC. He has been analyzing each readout separately and lining up the results afterward with a home-made script.

What he needs is multimodal data integration, meaning joint analysis of different measurement types, and the scVI-Tools skill bundle for Claude covers it. The model depends on the assay: TotalVI is for CITE-seq data, and MultiVI is for RNA+ATAC data. The bundle is a single skill built around scvi-tools and the scVerse ecosystem. Tomás installs the scvi-tools skill from its ZIP file in Claude Code or Claude.ai, then asks Claude for the TotalVI workflow on his CITE-seq dataset and the MultiVI workflow on his RNA+ATAC dataset.